**Placement and `tabs` rules for `browser_state`**

A `browser_state` block describes open tabs and state changes for the Claude API's browser use tool. Its placement is limited: it can't sit on an `is_error: true` result or on a result that doesn't answer a browser member call, and a result may hold at most one. Its contents are checked too. A non-empty `tabs` list needs exactly one entry with `active: true`, no `tab_id` may repeat, and every field must stay within its limits. Breaking a rule returns `invalid_request_error`. A valid block:

```json
{
  "type": "browser_state",
  "tabs": [
    { "tab_id": "tab-1", "title": "Documentation", "url": "https://example.com/docs", "active": true },
    { "tab_id": "tab-2", "title": "Pricing", "url": "https://example.com/pricing" }
  ]
}
```